**Q: I saw `r.json()` called straight on a raw response in some `anthropic` Python example, yet our 0.x codebase always goes through `r.http_response`. Were we doing it the long way for nothing?**

You had no other choice on 0.x. Its `LegacyAPIResponse` offered JSON and iterators only through the underlying response, as in `r.http_response.json()` or `r.http_response.iter_bytes()`. The example you saw targets the `anthropic` Python SDK 1.x, where `.with_raw_response` returns `APIResponse` or `AsyncAPIResponse`. Those classes add `r.json()`, `r.iter_bytes()`, `r.iter_text()` and `r.iter_lines()` directly.

After upgrading you may adopt the short forms, but nothing forces it: the `r.http_response` route still works in 1.x. On an async client, the direct forms are asynchronous, as in `await r.json()` and `async for chunk in r.iter_bytes():`.